**Q: I've worked with HubSpot contacts for years but never with logged emails. My understanding is that the plain-text and HTML versions of a message are separate properties. Correct?**

That's correct. The HubSpot `emails` object has `hs_email_text` and `hs_email_html` as two distinct properties. In the HubSpot CRM API reference of the `hubspot` plugin, part of Anthropic's `anthropics/claude-tag-plugins` repository, the key email properties are `hs_email_subject`, `hs_email_text`, `hs_email_html`, `hs_email_direction`, `hs_email_status` and `hs_timestamp`. Emails are an engagement type handled through the generic v3 object endpoints, and `hs_timestamp` is required when creating one. A list request can ask for them through the comma-separated `properties` parameter:

```
GET /crm/v3/objects/emails?properties=hs_email_subject,hs_email_text,hs_email_html
```